Three identifiers in a successful Claude API response are easy to tell apart by example. A value like `req_018EeWyXxfu5pfWkrYcMdjWG` belongs to the `request-id` header. A value like `0d0e7a3b-52f1-4c7e-9a51-3f6f2f7c1b9e` belongs to `anthropic-organization-id`. A value like `wrkspc_01JwQvzr7rXLA5AGx3HKfFUJ` names the workspace that the request's API key or access token resolved to, and it appears in `anthropic-workspace-id`, sent alongside the other two headers.